An operations manager, Hanna, runs long jobs in Claude Managed Agents, where Claude hands parts of the work to subagents. She often wants to ask a question while a slow tool is still running, and she would like the agents to stay productive during that wait.

Async tools address both wishes. Anthropic launched them on December 9, 2026, when Claude Managed Agents was in public beta. In Managed Agents, the feature is turned on when a session is created, so Hanna's setup needs to enable it at that moment. Claude and its subagents can then keep working while their tools run, and Claude can also respond to her messages in the meantime. At launch, async tools were available on Claude Opus 4.8 and newer models.